Priya is prototyping a question tool for her accounting team and wants the most direct way to let Claude answer from a financial report. The straightforward approach with the Claude API is to extract all the report's text and place it in the prompt together with the user's question:

```
Answer the user's question about the financial document.

<user_question>
{user_question}
</user_question>

<financial_document>
{financial_document}
</financial_document>
```

Her code fills `{user_question}` with what the user typed and `{financial_document}` with the extracted text. This is simpler than Retrieval Augmented Generation (RAG), which sends only relevant chunks of a document. It also has serious limitations: the report might exceed the hard limit on prompt length, very long prompts make Claude less effective, and larger prompts cost more and take longer to process.